**Q: New to this. My Claude Code self-hosted runner printed the message below. Is my token broken?**

```
decode-token error: this is a proxy session token
```

Nothing is broken. On a runner behind the self-hosted Agent Proxy, this message is expected, because the session's token works only through the proxy. You need to act only if a wrapper script or lifecycle hook depends on the token's claims. In that case, register the runner directly with Anthropic and then start a new session. Direct registration means reopening direct Anthropic API access and using the `--no-agent-proxy-session-tokens` flag or `SELF_HOSTED_RUNNER_NO_AGENT_PROXY_SESSION_TOKENS=1`, and that open access lets sessions reach the API without the proxy.